Claude Fable 5.1 and Claude Fable 5.2 share a set of request rules on the Claude API. Thinking is always on. Prefill and sampling parameters are not available. Forced tool use, meaning `tool_choice` of `any` or `tool`, returns a 400. Both default to effort `high`, need at least 512 tokens for caching, offer a 1M context and 128K max output, and use Claude Fable 5's tokenizer.